Priyanka runs platform operations at a logistics company and keeps a spreadsheet of which Claude workspaces belong to each telemetry destination. The spreadsheet drifts whenever a colleague changes a destination, and she wants the real list straight from the system.

The Claude API has an endpoint for this, List Telemetry Destination Workspaces:

```
GET /v1/organizations/telemetry_destinations/{destination_id}/workspaces
```

It returns the workspaces on one destination's workspace list, with the newest entry first. Priyanka puts the destination's `tdst_...` ID in the path and reads the `data` array, where recent additions appear at the top. Two details affect her comparison with the spreadsheet. Archived workspaces are part of the list, and a destination whose `workspaces.type` is `all` has no list, so its page comes back empty.